`purview_sensitivity_labels`, the Microsoft Purview label field in the Claude Compliance API's chat file metadata, has a `type` that is not enough to tell whether a file was labeled. A `type` of `found` does not by itself mean the file had a label. The only result meaning that the file had no label is `found` together with an empty `labels`. Any rule looking for labeled files must therefore test the entries of `labels`, not only `type`. A `type` the caller does not recognize should be treated as an answer that is not known.